The bedrock-runtime offering, named Amazon Bedrock (bedrock-runtime), lists vision for one API, the Messages API, and covers all Claude models there. Vision means sending images to Claude as input. Its conditions on this platform are that images use base64 sources only, that a single image stays within 5 MB when base64-encoded, and that the request fits a lower total request size.